The Claude in Chrome side panel puts Claude right next to the page open in Google Chrome. Claude sees what is on that page and can act on it by reading, clicking, typing, navigating, and filling forms. The panel, available on paid plans, is a good fit for in-the-moment browsing tasks: summarizing or comparing what is open across tabs, pulling details off a page into a note, doc, or form, and walking through a task on a site step by step while the user watches.